Dismissing the approval prompt for a project's MCP (Model Context Protocol) servers isn't final in Claude Code. The prompt, which asks you to approve the servers listed in `.mcp.json`, can be shown a second time. Getting it back takes two steps, a command followed by a restart of Claude Code. The command is:

```bash
claude mcp reset-project-choices
```